A developer at an online pottery-supply shop wrapped every Claude API call in a hand-written loop that sleeps and tries again whenever the service says it is busy. She now wants five attempts for the overnight catalog refresh and is about to edit the loop.

That loop duplicates what the Anthropic SDKs already do. They retry 429 rate-limit errors and 5xx server errors automatically, with exponential backoff, meaning each wait is longer than the last. The default is `max_retries=2`. To get different behavior, she removes her loop and sets the SDK's `max_retries` option to the number she wants.

One kind of 429 will not clear by retrying. When an organization reaches its usage tier's monthly spend cap, the response has no `retry-after` header, and retries fail until access resumes.